**Q: Best-effort retries all succeed, yet some show no fallback credit discount. How do I find out why?**

Log `usage.fallback_credit.status.reason` from each retry's response. In fallback credit, a Claude Platform beta (`fallback-credit-2026-07-01`), a refusal's credit token gets previously cached tokens billed at the fallback model's cache read price. A best-effort retry is one that still succeeds when that token fails, and it is then billed at the normal price. Success therefore doesn't show that the credit applied, and the reason field is how you find the cause of a failed token. Watch it routinely, since a retry served at the normal price is never credited later.